Claude Desktop on third-party (3P) gained two-way file transfers with managed Model Context Protocol (MCP) servers, according to an Anthropic changelog entry dated December 16, 2026. The entry, titled "You can now send and save files with managed MCP servers," says that the app can send files to the HTTP servers among an organization's managed MCP servers and save the files those servers return. It is filed under the Claude product, the Desktop surface and the IT and admins department.